With an hour left before a campaign sign-off, a solo in-house lawyer must choose which legal references in a draft review to check first. The marketing-claims-review skill in the `product-legal` plugin of Anthropic's claude-for-legal repository helps by sorting citations that come from the model's own knowledge into three tiers instead of one blanket tag.

`[settled]` marks stable, well-known statutory and regulatory references, such as FTC Act § 5 or Lanham Act § 43(a) as a concept. These still need verifying before copy is approved, but at lower priority. `[verify]` marks items such as specific FTC enforcement actions, NAD decisions, state UDAP statutes, sector-specific rules, platform policies, case holdings, thresholds, effective dates and recent updates. `[verify-pinpoint]` marks pinpoint citations, such as subsection letters or case paragraph numbers, which should always be verified against a primary source.